The frontmatter fields `keep-coding-instructions` and `force-for-plugin`, together with `name` and `description`, form the field set for one Claude Code file type: the output style. An output style is a custom instruction set that adjusts how Claude works. It is stored as a Markdown file under `output-styles/`, and those four fields go in the YAML block at the top of that file.